**My system prompt tells the executor to summarize the problem in the advisor call's arguments. Will that work?**

It can't, because the call has no usable arguments. In the Messages API's beta advisor tool, the `server_tool_use` block that the executor (the model running your task) emits always has `input` equal to `{}`. The executor decides when to consult, and the server assembles what the advisor model sees from the transcript.

That transcript covers your system prompt, the tool definitions, earlier turns and tool results, and the text that the executor has written so far in the current turn. A summary written as ordinary text before the call is therefore part of it. Avoid relying on the executor's thinking blocks, since a plan that exists only there might not reach the advisor.